**Transport errors from Inference hooks**

*We keep seeing `DlpWebhookTransportError`. Our server logs look clean, and I'm worried enough of these will trip the breaker. What's going on?*

This error means the connection to your AI security server failed, or dropped before a full answer arrived. Typical causes are a hostname that didn't resolve, a hostname that resolved to a private address, a refused or reset connection, and a failed TLS handshake. Although its category is `webhook_error`, a network problem on Anthropic's side can surface under the same name, so the cause isn't always on your end.

As for the circuit breaker, the mechanism that stops Inference hooks enforcement in Claude Enterprise after sustained server failures, `DlpWebhookTransportError` does not count toward it. These failures do still raise **Failures per minute**.